**Q: I wrapped `$.session.send` in try/catch to detect failed deliveries in my Claude Code mod, but the catch never runs. How do I know whether a message got through?**

The call resolves either way, so inspect the result. You get `{ isDelivered: true }` once the message is queued, or `{ isDelivered: false, reason }` when nothing was delivered. This hook handles a registered `/ping` command, with the target session id typed after it:

```javascript
on('command.run', { command: 'ping' }, async ($, e) => {
  const sent = await $.session.send({ to: { sessionId: e.args }, text: 'Status? One line.' })
  if (!sent.isDelivered) $.ui.toast('Not delivered: ' + sent.reason)
  return {}
})
```

On success, nothing prints in your transcript because the hook returns `{}`. On failure, a toast notification shows the reason.